**Request ledger for one stock question with Claude interleaved thinking**

Interleaved thinking on the Claude API means that Claude reasons afresh after every tool result. This ledger follows the sample run of Anthropic's Python inventory agent on `claude-opus-5-6`, with adaptive thinking and summarized display. The shop records are fictional, and the thinking and answer wording is illustrative. The user asks whether product MUG-7 will sell out before a reorder lands.

| Request | New information for Claude | Reasoning shown | How the response ends |
|---|---|---|---|
| 1 | The question | Stock and sales for MUG-7 are needed first | Call for `MUG-7` |
| 2 | 140 in stock, 45 sold weekly, supplier SUP-2 | Stock lasts about 3 weeks, and the lead time is needed | Call for `SUP-2` |
| 3 | Lead time of 4 weeks | A gap of about 1 week | Text answer: yes, it sells out |

All three rows belong to a single assistant turn. The turn stretches over several requests because the program has to deliver each tool result before Claude can go on. Row 2 shows the effect of the interleaving, since the lookup of SUP-2 grows out of the reasoning about the product record.

Two features of this ledger are not guaranteed in other runs. Every row here has reasoning, but under adaptive thinking Claude may leave the thinking block out when the next move is obvious. A thinking block that does appear is at the start of its response.

The sample also prints short remarks ahead of the calls, such as "I'll start with the product record." Here they are text. A note of this kind arrives as thinking when it is a progress update.